**Q: How do I choose which transcripts to show in a `/claude-api hillclimb` report? Random sample?**

Choose them deliberately. Pick cases that illustrate the behavior your changes were targeting. If the winning edit was meant to improve how your Claude app uses a `summarize` tool, for instance, show cases where that tool matters.

Present each one as a before/after pair: the same prompt run under the baseline and under the winning version, placed side by side. Two or three pairs is the right amount for the report. Their job is to let the reader see the quality change with their own eyes instead of taking the score on faith. For the remaining transcripts and per-case detail, point readers to `report.html`, which the loop regenerates at the end.